**Automated sync** and `setup.skip` are the two Argo CD settings that a Claude Enterprise MCP tunnel domain or ID correction changes and later puts back. At the start, you turn automated sync off, because it deploys each edit immediately, and you record `setup.skip` before setting it to `false`. Both are restored in the correction's final step, once the unused credentials have been revoked: `setup.skip` returns to the value that you recorded, and automated sync is turned on again.